A small agency runs code audits for client websites from a shell script, without an SDK. For each audit the developer wants a readable label, the client's code and a spending ceiling, and she needs to know which request carries them.

In Claude Managed Agents (beta `managed-agents-2026-04-01`), all three go in the body that creates a session, `POST /v1/sessions`. That body can include `agent`, `environment_id`, `async_tools`, `title`, `resources` and `budget`. The `agent` object points to an existing agent, and its `version` may be left out, as in `{"type": "agent", "id": "agent_abc123"}`. The budget amount is in cents, so this one caps spend at $25.00.

```json
{
  "agent": { "type": "agent", "id": "agent_abc123", "version": 1 },
  "environment_id": "env_abc123",
  "async_tools": { "type": "enabled" },
  "title": "Code review session",
  "resources": [
    {
      "type": "github_repository",
      "url": "https://github.com/owner/repo",
      "mount_path": "/workspace/repo",
      "authorization_token": "ghp_...",
      "checkout": { "type": "branch", "name": "feature-branch" }
    }
  ],
  "budget": {
    "type": "limit",
    "max_list_cost": { "amount": "2500", "currency": "USD" }
  }
}
```